A fitness-coaching app runs its agent on the Claude API, and the team is preparing a second deployment on Amazon Bedrock. Their code hard-codes one beta name for all memory store calls, and the developer asks whether that constant can be reused.

It has to change. Memory store endpoints are a beta (experimental) API, and the beta name they take depends on the platform:

| Platform | Beta for memory store endpoints |
| --- | --- |
| Claude API | `agent-memory-2026-07-22` |
| Claude Managed Agents for Amazon Bedrock | `managed-agents-2026-04-01` |

On Claude Managed Agents for Amazon Bedrock, the team uses `managed-agents-2026-04-01` in place of `agent-memory-2026-07-22`. Selecting one value per platform fits better than sending both, because the Claude API returns a `400` error when a memory store request carries the two together.